**Q: Most of my day goes to chasing orders and payment links in Paytm, so before I connect anything I'd like to know what Claude actually gets for those. Which tools in Paytm Payment Gateway cover them?**

Five of the 12 tools in Paytm Payment Gateway, a Claude marketplace listing that connects a Paytm merchant account to Claude, fall in those two areas. The three order tools are `fetch_all_orders`, `fetch_order_status` and `fetch_order_by_transaction_id`. The two payment link tools are `fetch_payment_links` and `fetch_transactions_by_link_id`. The listing counts looking up transactions and searching payment links among the things a user can do through conversation with Claude.